Tomás, a graduate student, downloaded an analysis tool he has never run, and he wants it to see his project folder but nothing else in his home directory. Anthropic Sandbox Runtime (srt), which limits what a process may read, write and reach, calls this workspace-only filesystem access. The recipe first denies reads under `/Users` and then re-allows `.`, the current working directory, for reading and writing:

```json
{
  "network": {
    "allowedDomains": [],
    "deniedDomains": []
  },
  "filesystem": {
    "denyRead": ["/Users"],
    "allowRead": ["."],
    "allowWrite": ["."],
    "denyWrite": []
  }
}
```

On Linux he would write `/home` in place of `/Users`. System paths such as `/usr` and `/lib` stay readable, because the deny covers only the home directories. The settings go in `~/.srt-settings.json`.